The couple using a wedding-planning app has tapped "Approve" on a step that the agent paused, and the Go backend must now say which step the answer is for. Its developer was about to pass the tool's name.

Claude Managed Agents identifies the call by the ID of the paused event. In the Anthropic Go SDK (under `client.Beta`), the confirmation is filled with `ToolUseID`, taken from `current.ID`, and `Result`, holding allow or deny. It travels in the `OfUserToolConfirmation` field and is sent from within the stream loop, where `current` is `stream.Current()`.

```go
if _, err := client.Beta.Sessions.Events.Send(ctx, session.ID, anthropic.BetaSessionEventSendParams{
    Events: []anthropic.BetaManagedAgentsEventParamsUnion{{
        OfUserToolConfirmation: &anthropic.BetaManagedAgentsUserToolConfirmationEventParams{
            ToolUseID: current.ID,
            Result:    anthropic.BetaManagedAgentsUserToolConfirmationEventParamsResultAllow,
        },
    }},
}); err != nil {
    panic(err)
}
```

A refusal uses `anthropic.BetaManagedAgentsUserToolConfirmationEventParamsResultDeny`, which is also the answer for unattended runs.